Consider a company with two organizations on the Claude API and a third on Microsoft Foundry, all linked in Anthropic's Verification Portal. Whoever accepts for the group must be an admin of both Claude API organizations but needn't be an admin of the Foundry one. Linked organizations on Claude Platform on AWS and Claude Models on Google Cloud (Anthropic managed) get the same exception as Microsoft Foundry. This is the admin rule for accepting the Platform Zero Data Retention terms across linked organizations.